Daniel steps through the setup wizard for the Claude Office add-ins and finds no place to enter his firm's proxy address for Microsoft Foundry. Some colleagues are already using Claude in PowerPoint on the direct connection.

Until the setup wizard accepts the keys `azure_base_url` (a gateway in front of Foundry) and `gcp_base_url` (a gateway in front of Vertex AI), an admin has two ways to supply them. He can add the key to the generated manifest URL by hand, or deliver it per user through a bootstrap endpoint.

Setting the key does not move existing users. Anyone who connected beforehand keeps the direct connection until they log out and sign in again. Daniel asks those colleagues to select More options, then Logout, and warns them first that logging out deletes saved Claude for Outlook conversations and writing style.